Going from 7 correct answers to 25 of 25 would normally be expected to cost more, yet in one Anthropic test on the Claude Platform it came with a bill 92% lower and a quicker run. The workload was a 25-question data task, and prompt caching was off during the measurement, a condition that belongs with the 92% figure. What produced the change was handling the data files through code execution.